To find out which amount of thinking is recommended for a model in the Claude app, look for the level labeled "Default". You reach the levels by clicking the model name beside the send button and then "Effort". They are available when you chat with Claude Opus 5.5, Opus 5, Opus 4.7 or Opus 4.6; Sonnet 5.5, Sonnet 5 or Sonnet 4.6; Fable 5.2, Fable 5.1 or Fable 5; or Haiku 5.5. This control is known as the effort selector.